The Brightcove MCP server links Claude to a user's Brightcove account and covers players, live video and analytics among its capabilities. With it, users can create and configure players and embeds. They can also create and manage live jobs and schedules, and query analytics for videos and for the account. The server is offered as the Brightcove plugin in the Claude marketplace.